An incident responder at a game studio gets an alert that a Claude credential was used oddly overnight. The alert alone cannot tell him whether a build job misfired or someone took over the server, so he lines up timestamps from the machine's logs by hand.

Sysdig's integration with the Claude Compliance API, the interface that security platforms use to read Claude activity, makes that match for him. It detects suspicious Claude credential activity and correlates it with runtime and security events on the same machine. Isolated API alerts become evidence of misuse, and the team can respond with full context.

The Compliance API is available to Claude Enterprise plans and Claude Platform customers. For Claude Enterprise, the Primary Owner must enable it in Organization settings > API before anyone creates an access key. The Sysdig setup guide gives the remaining steps.